Danielle, a chief of staff, regards the Slack channels she wants summarized as sensitive, and she would rather the bot reading them had no ability to post in them. She is setting up the daily-brief quickstart, a scheduled agent on Claude Managed Agents.

With the default single Slack app, the bot token can post to any channel the bot belongs to, and it must belong to the source channels to read them. Only a prompt rule keeps its posts in the destination.

For sensitive source channels, the quickstart's README recommends two Slack apps instead. One is read-only and serves the sources. The other holds the `chat:write` scope and is invited only to the destination channel. Danielle stores them as two credentials in the vault, the resource that holds the deployment's Slack and GitHub credentials.